# Blocking models in Claude Code with `deniedModels`

Claude Code reads model restrictions from its settings files. The `availableModels` key is an allowlist of models that users may select, and `deniedModels` is the matching blocklist. A model named in `deniedModels` is blocked even when the allowlist permits it, and the key also works when no allowlist exists. A blocked model disappears from the `/model` picker, Claude Code refuses it as a selection, and the picker's Default option passes over it as well.

The value is an array of model aliases or model IDs. It is unset by default, so nothing is blocked until an administrator adds entries. The key needs Claude Code v2.1.283 or later and belongs to the Managed scope, meaning the settings that an organization deploys. If it appears in user, project or local settings, or in settings passed with `--settings`, Claude Code ignores it and shows a warning.

How much an entry blocks depends on how it is written:

| Entry | What it blocks |
| :- | :- |
| `"opus"` (family alias) | Every model in the Opus family |
| `"claude-opus-5-5"` | Opus 5.5 in every spelling, including dated and provider-specific IDs |
| `"claude-opus-5"` (no minor version) | Opus 5 and later minor versions such as Opus 5.5 |
| `"claude-opus-5-0"` | Opus 5 alone |
| `best`, `opusplan`, `default` | Nothing, because these entries are ignored |

The third and fourth rows need care. An ID without a minor version reaches forward to later minor releases, so an administrator who wants to remove Opus 5 and keep Opus 5.5 writes `"claude-opus-5-0"`.